A business intelligence developer has connected Claude Code to her company's Atlan catalog. Searching and tracing lineage work, but she finds no tool for running a SQL query, and she suspects a broken installation.

A missing SQL tool can be the expected default. In the Atlan plugin for Claude Code, three additional tools are available only via tenant feature flags: structured asset search, DSL-based querying (queries written in a domain-specific language), and SQL execution. A tenant feature flag is a switch that applies to the organization's tenant, so these tools are outside the 12 that are enabled by default, out of 15 in all. What she should check is whether the flag for SQL execution is enabled for her tenant.